A sales agent at a tour operator has a crowded morning ahead. A family has asked for a trip, several proposals have had no reply, a hotel has sent new rates, and a company wants a group outing arranged. He asks whether one tool can take on all of it.

According to its Claude marketplace listing, the itinovo CRM plugin covers each of these jobs inside itinovo, a CRM for travel agencies, tour operators and DMCs. By talking to Claude, users can turn a client's request into a draft quote, follow up the quotes waiting for an answer, load suppliers' price lists and confirmations, set up groups and events, and turn old offers into templates.

The family's request therefore becomes a draft quote, the hotel's rates go in as a supplier's price list, and the company outing falls under groups and events.